**Q: I thought the fix Claude recommended for the scraper in the Cookbook memory tutorial was adding a lock. Am I misremembering?**

You are thinking of Option 1. In the Claude Cookbook memory tool tutorial (May 22, 2025), Claude Sonnet 4.6 (`claude-sonnet-4-6`) recommended Option 3 for the multi-threaded Python scraper, which avoids shared state. It uses local lists, appends each future's result in the main thread only, and assigns the instance variables once, after all threads complete. A future is the handle that `executor.submit()` returns for submitted work.

```python
results = []
failed_urls = []

with ThreadPoolExecutor(max_workers=self.max_workers) as executor:
    futures = [executor.submit(self.fetch_url, url) for url in urls]
    for future in as_completed(futures):
        result = future.result()
        if "error" in result:
            failed_urls.append(result["url"])
        else:
            results.append(result)

self.results = results
self.failed_urls = failed_urls
return self.results
```